**Decision guide: questions to settle before production**

The Kubernetes tier of the Claude Agent SDK hosting cookbook (anthropics/claude-cookbooks) gives each session its own pod behind a gateway. A team taking it beyond a demo has these choices to make.

**Which cluster, registry and front door?** The manifests are not tied to a cloud. After `kind` has proved the topology locally, the same files run on EKS, AKS, GKE, OpenShift or bare metal once the registry (ECR, ACR, GHCR, Artifact Registry or similar) and the entry point are swapped. The `gateway` Service can sit behind a cloud LoadBalancer, an Ingress controller or a service mesh gateway.

**Does the network plugin enforce NetworkPolicy?** The agent runs code chosen by the model. The egress proxy and NetworkPolicy keep a prompt-injected agent away from arbitrary hosts, but only on a CNI that enforces the policy.

**How will nodes pull images?** Use `imagePullSecrets`, IRSA/Workload Identity or a public registry.

**Who authenticates callers?** The static `GATEWAY_TENANTS` tokens are a placeholder for real credentials. Put an identity provider or API gateway, with TLS and auth, ahead of the gateway before any public exposure.

**Where does session history live?**

- To leave `server.py` unchanged, mount a PersistentVolumeClaim at `/data` instead of local disk and have the gateway reattach it when the session comes back. The cost is that each session is bound to a volume in one zone.
- To copy `/data` to external storage, use the SDK's `SessionStore`. The local write comes first, the store only mirrors it, and `mirror_error` is non-fatal. The notebook's "Making it production-ready" section describes this approach, which requires a small `server.py` hook that the cookbook has not yet added.